One string, two nested objects and one list of objects can live in a single schema for Claude's JSON. The Python model below combines them, and a default appears on exactly one field: `errors` is set to `None`, while `status`, `data` and `metadata` have no default.

```python
from pydantic import BaseModel


class Payload(BaseModel):
    message: str


class APIError(BaseModel):
    code: str
    detail: str


class Metadata(BaseModel):
    request_id: str


class APIResponse(BaseModel):
    status: str
    data: Payload
    errors: list[APIError] | None = None
    metadata: Metadata
```

A model built this way is used with structured outputs, Claude Platform's schema-following feature, by passing it as `output_format` to `client.messages.parse` in the Anthropic Python SDK.